A chief operating officer at a hotel group wants managers in housekeeping, sales and finance to answer their own data questions instead of queuing for the reporting team. Opening the data to that many people raises practical questions for him: whether answers will be reliable, and who can reach what.

The Blaze SQL plugin's listing in the Claude marketplace makes a claim about this company-wide use. In its words: "With context management, observability, and comprehensive access controls, BlazeSQL turns Claude into an enterprise-ready AI Data Analyst for reliable self-service across your entire company." Self-service here means staff getting answers from data themselves. The listing rests the claim on three named features, which are context management, observability and comprehensive access controls. The officer should read "enterprise-ready" and "reliable" as the listing's own description of BlazeSQL when he weighs it for his managers.